**Q: I assumed a Claude Code plugin's npm source could point at anything npm is able to install. Now I get "An npm plugin source must name a registry package". What am I missing?**

Claude Code is stricter than that assumption. When a plugin uses npm as its source, that source has to name a registry package. The error `An npm plugin source must name a registry package` is how Claude Code reports an npm source that does not meet this rule. Look at the plugin's npm source and make sure that what it names is a package in a registry.